**Who controls the data that Users submit on Team and Enterprise plans?**

Data that Users submit in a Claude Team or Enterprise account stays under the control of the customer organization that created the account. These two plans make up Claude for Work, one of Anthropic's commercial products. Anthropic's Commercial Terms of Service give the customer's position a name: the customer is the "Controller" of its Users' submitted data. The designation applies when a commercial customer creates a Claude for Work account.